A carpenter spends most of the day with both hands busy and a list of suppliers, clients and delivery firms to phone. She already uses Claude and wonders whether it can be linked to her phone line so that those calls get made for her.

Popcorn is built for that. It is a plugin listed in the Claude marketplace at claude.com/marketplace/plugins/popcorn-mcp, and its listing describes it in one line: "Connect your phone number to Claude and make calls." The listing page has an "Add to Claude" button. With her number connected, she tells Claude who to call and what she needs, and her Popcorn Assistant makes the call once she has approved the plan.